A freelance web developer juggles four clients, and his Claude Code sidebar in VS Code has grown into one long list of sessions. He has been prefixing titles with client names so he can find related ones by eye.

Session groups organize the list directly. Claude Code 2.1.229 (August 12, 2026) added them to the sidebar in VS Code. Right-clicking lets him create, rename or delete a group, so he can make one per client. To sort the backlog quickly, he uses Cmd-click or Ctrl-click, or Shift-click, to pick several sessions and move them at once. When a client's name changes or a project ends, the same right-click menu renames or deletes the group.